# Troubleshooting: a slide shows a link where a video should play

**Applies to:** decks made with Slides in Claude Desktop on third-party (3P).

**Expected behavior.** In Claude Desktop 20.3155.0 or later, a user pastes a video's link onto a slide and the deck plays it. The supported sites are YouTube, Vimeo, Loom, and Google Drive, and videos are on by default.

**Cases in which the slide links to the video instead of playing it:**

1. An admin set `artifactsEmbeddedVideosEnabled` to `false`, which turns videos off. Admins should update devices to 20.3155.0 or later before they set this key, because an earlier version doesn't recognize it.
2. `disableNonessentialServices` is `true`. Design and Slides keep working with this setting, but without videos.
3. The organization is HIPAA-ready. This case applies to organizations on the Enterprise Admin Console.
4. The organization uses Claude for Government, where videos are off by default.

**If none of the four cases applies,** check the version and the network. The player loads directly from the video's site, so the device must be able to reach that site's hosts.

**A related symptom: a missing web image or font.** The video settings don't explain this. Inside Claude Desktop, designs and decks load no images, fonts, or scripts from the web. An exported HTML file can load them when someone opens it in a browser, so the export may differ from the in-app view.

**Where a clicked link opens.** From 18.57950.0, links in designs and decks open in the user's web browser. From 20.10192.0, a link to another of the user's own designs or decks opens in Claude Desktop instead.